**Design note: raw question search versus Claude-generated keywords**

The Claude Cookbook recipe "Retrieval-augmented generation using Pinecone" (February 18, 2024, Python, written for the older claude-2.1 model) shows two ways to retrieve Amazon product descriptions from a Pinecone vector index, and it uses the second for its final answer.

**Direct search.** The simplest design embeds the user's natural language question with Voyage AI and searches the index with that one vector, returning descriptions close in meaning. For "I want to get my daughter more interested in science. What kind of gifts should I get her?" this produced five matches ranked from the highest score down, from about 0.773 to about 0.765. Most were science kits, among them the Scientific Explorer My First Science kit and a magnet kit. The recipe calls these results good but open to improvement.

**Keyword expansion.** The improved design asks Claude to turn the question into search keywords first. Searching on several keywords makes a wide, diverse pass over the index and surfaces more relevant product descriptions. The prompt sent to claude-2.1 asks for a list of 5 very diverse keywords for finding products on Amazon, formatted as JSON with one property named "keywords" whose value is a list of strings, with the instruction "Only output valid JSON."

**Why JSON.** The keywords feed straight into code, and a JSON object is easy to parse out of Claude's output. With `keyword_json` holding the returned object:

```python
import json

data = json.loads(keyword_json)
keywords_list = data["keywords"]
```

Each keyword in `keywords_list` is then embedded with voyage-2 and queried with `top_k=3`. The collected descriptions are formatted into a second prompt that Claude uses to answer the original question.